`ZoomVideoSDKRawDataMemoryMode` is the memory mode enum for raw data in the Zoom Video SDK for Windows. It offers two modes, stack and heap, as documented in the API reference of the partner-built Zoom plugin in anthropics/knowledge-work-plugins. Each value joins the word `Stack` or `Heap` directly to the enum name, with no underscore between them.

```cpp
enum ZoomVideoSDKRawDataMemoryMode {
    ZoomVideoSDKRawDataMemoryModeStack,
    ZoomVideoSDKRawDataMemoryModeHeap
};
```